An equity research analyst covering a fast-expanding software company worries that a standard five-year forecast will stop well before the business settles down. The dcf-model skill in Anthropic's financial-services repository, which guides discounted cash flow (DCF) valuation, treats high-growth technology companies as a distinct variation. For them it recommends a longer projection period of 7-10 years and higher initial growth rates of 20-30%. Margins should expand significantly over time. The weighted average cost of capital (WACC), the rate used to discount the cash flows, should be higher, at 12-15%. The skill also recommends modeling unit economics, such as the number of users and ARPU (average revenue per user). The analyst would therefore extend the forecast to at least seven years and add rows for user counts and revenue per user.